**Side by side: Google managed and Anthropic managed Claude in PHP**

"Claude Models on Google Cloud" names two offerings, told apart by who manages them. The Anthropic PHP SDK treats them as separate integrations with separate classes.

| | Google managed | Anthropic managed |
|---|---|---|
| Class | `Anthropic\Vertex\Client` | `Anthropic\GoogleCloud\Client` |
| Creation | `::fromEnvironment()` | `new Anthropic\GoogleCloud\Client(workspaceId: ...)` |
| Status | Not marked beta | Beta |

The class name with "GoogleCloud" in it belongs to the Anthropic managed offering, which is easy to guess backwards. That beta client requires `google/auth` as a soft dependency, a package that the project needs alongside the SDK in order to use this client. It takes a workspace ID either through the `workspaceId` argument or through the environment variable `ANTHROPIC_GOOGLE_CLOUD_WORKSPACE_ID`.

The pair also illustrates the two ways in which platform clients come into being. `Anthropic\Vertex\Client` is built by a static constructor, a method called on the class, and it shares that habit with `Anthropic\Bedrock\Client` and `Anthropic\Foundry\Client`. `Anthropic\GoogleCloud\Client` is built with `new` and named arguments, as are `Anthropic\Bedrock\MantleClient` and the beta `Anthropic\Aws\Client`.

Those six classes match the six cloud integrations that the SDK supports in addition to the Claude API itself. Google Cloud accounts for two of them. AWS accounts for three: Amazon Bedrock (`bedrock-mantle`), Amazon Bedrock (`bedrock-runtime`) and Claude Platform on AWS, the last in beta. Microsoft Foundry is the sixth.